**I'm forecasting Claude API spend. Since thinking titles hide the reasoning, I budgeted only for the tokens in the titles. Correct?**

That forecast will come in low. Thinking titles change what the stream shows you, short status lines about Claude's current work, but you are billed for the full thinking tokens behind them. A long reasoning pass that yields two titles, or none, is charged for all of its thinking.

So setting `thinking.display` to `"titles"` on a streamed Messages API request (with the `thinking-display-titles-2026-12-01` beta, as the feature is in beta) is an interface decision and no way to save money. Base the budget on the full thinking tokens, not on the length of the text that appears on screen.